**Q: Moving my TypeScript Agent SDK app to a Linux box. Does the sandbox need anything extra there?**

Yes. The command sandbox in the TypeScript Agent SDK (`@anthropic-ai/claude-agent-sdk`), which you turn on with `sandbox: { enabled: true }` in the `query()` options, depends on platform support. On Linux it also needs tools like `bubblewrap` and `socat`, so make sure the machine or image that runs your app has them.

If an enabled sandbox fails its startup check, the session stops at startup by default, because `failIfUnavailable` defaults to `true`. In that case `query()` reports a `result` message with `subtype` `"error_during_execution"` and puts the reason in `errors`.